**Q: For liquid handler data, I write one Allotrope measurement for the aspirate and another for the dispense, each tagged with a transfer type. Standard practice, right?**

No. The field classification guide in the Bio-Research plugin's instrument-data-to-allotrope skill marks separate records with a `transfer type` of "Aspirate" and "Dispense" as wrong. In the Allotrope Simple Model (ASM), one liquid handler measurement represents a complete transfer, aspirate plus dispense. That single record's `sample document` holds both the source and destination wells and plates:

```json
{
  "measurement identifier": "TRANSFER_001",
  "sample document": {
    "source well location identifier": "1",
    "destination well location identifier": "2",
    "source well plate identifier": "96WP001",
    "destination well plate identifier": "96WP002"
  },
  "aspiration volume": {"value": 26, "unit": "μL"},
  "transfer volume": {"value": 26, "unit": "μL"}
}
```